**Reversing a denied connector request**

After a Claude Enterprise organization denies its members' Connector Request for a directory connector, nobody is left waiting, so the Admin API has nothing to approve. An organization that changes its mind can turn the connector on in claude.ai's settings. It can instead lift any Connector Request Block, the setting that stops members from asking, wait for a member to ask again, and then approve. Until then, `POST /v1/organizations/connector_requests/{directory_connector_id}/approve` answers HTTP 400 with error code `connector_request_denied`. This beta Connectors API excludes Claude Console organizations and organizations with HIPAA readiness enabled.